A developer at a language school has been asked to put lessons inside the school's own website, with the page reacting as students come and go during a call. She already works with Claude and wants to know which approach fits.

The partner-built Zoom plugin in the GitHub repository anthropics/knowledge-work-plugins covers this in its guide "Retrieve Meeting Details and Subscribe to Events". The guide notes that "subscribe to events" has several meanings in Zoom, each needing a different combination of skills. Her case matches Pattern 3, titled "REST API + Meeting SDK Events (Client-Side In-Meeting)". It chains two skills in order: `zoom-rest-api` → `zoom-meeting-sdk`. The first retrieves the meeting's details from Zoom's API. The second has the user join the meeting in the browser and listen for events while inside it.